**Subscribe timing for Zoom screen share raw data**

Subscribe timing is one of the common pitfalls named in the Windows screen share capture guide of the Zoom plugin in anthropics/knowledge-work-plugins. Its warning reads: "Subscribe after sharing starts, not before". A related pitfall, "No share data", tells Zoom Meeting SDK developers to make sure someone is actually sharing before they subscribe. The example code returns without subscribing when no sharer is found.

```cpp
unsigned int userId = getSharingUserId();
if (userId == 0) {
    std::cout << "No sharing user to subscribe to" << std::endl;
    return;
}
err = g_shareRenderer->subscribe(userId, RAW_DATA_TYPE_SHARE);
```